**Active** is the review result that lets any Claude user sign in to a published Sign in with Claude OAuth app (beta). The alternative result is **Not approved**, which leaves sign-in open only to test users, the people that you listed for testing in the Claude Console. If you receive **Not approved** and want Anthropic to review the app again, contact Anthropic support.